**Only the call that the fix names**

A crossword publisher's editing tool has a conversation with five slow grid validation jobs, each answered first with "in progress" and later with a verdict. An error fix points at one of those calls, and the developer starts writing a script to rewrite all five.

That is more work than required. Some fixes for async tool errors on the Claude Messages API ask for async calls to become ordinary calls, each with one final result. When a fix names a single call, the conversion applies to that call alone.

Where the edit happens depends on the setup. On a message thread, the developer edits the app's own copy of the conversation and replays it in a new create request. The edits invalidate the prompt cache from the first edited message on, and they can fail the prefix check if responses have thinking blocks.